Session affinity in the `cma-sandboxes` Helm chart for Claude Managed Agents (beta) means that all messages of a session are delivered to that session's sandbox. The pod does not run forever: it stops once the session has been idle for the time in `sandbox.idleTimeout`, which defaults to 30 minutes. The `/workspace` volume outlives the stopped pod and lasts until the session ends, and a later message starts a pod attached to that same volume.